**Engineering standard: supplying and refreshing Okta tokens across languages**

This standard applies to services and shells that call the Claude API with Workload Identity Federation (WIF) and Okta. The *identity token* is the JWT from Okta, and the *access token* is the short-lived Anthropic credential it is exchanged for.

**Rule 1. Use the SDK's own option for the identity token.** The name varies by language:

| Language | Option |
|---|---|
| C# | `IdentityTokenProvider` |
| Go | `option.WithFederationTokenProvider()` |
| Java | `IdentityTokenConfig` |
| PHP | `identityProvider` |
| Python | `identity_token_provider` |
| Rust | `.identity_token()` |
| TypeScript | `identityTokenProvider` |

TypeScript and C# differ only in the case of the first letter, so copy the name from the row for the language in use.

**Rule 2. A provider returns a fresh token.** Where the option takes a token provider, the SDK invokes it each time the Anthropic access token approaches expiry. A provider that fetches one Okta token at startup and returns it forever violates this rule, because the SDK would present the same JWT at every later exchange. Put the request to Okta's token endpoint inside the provider.

**Rule 3. Long-running `ant` shells refresh a file.** The `ant` CLI takes its identity token from the file named by `ANTHROPIC_IDENTITY_TOKEN_FILE` and reads it again on each exchange. A shell that stays open needs a timer that fetches a new Okta token and rewrites that file.

**Review question.** For any change, ask what supplies a new Okta token at the next exchange. Acceptable answers include the provider function and the file timer.